A `SpendSummary` is one row in the `data` array returned by the Claude API's List Effective Spend Limits endpoint, `GET /v1/organizations/spend_limits/effective`, which is supported for Claude Enterprise organizations and not for Claude Console organizations. Each row has nine fields: `actor`, `amount`, `auto_raise`, `currency`, `period`, `period_to_date_spend`, `scope`, `source` and `spend_limit_id`. One row is returned for each member and period for which the member resolves a spend limit.